**Keeping a cookbook's setup clean**

Grouped installs, dotenv, and constants make up the preferred setup for a Claude cookbook notebook. The dotenv call is:

```python
dotenv.load_dotenv()
```

Writing `os.environ["API_KEY"] = "your_key"` in its place gets flagged. So do model names hardcoded across the notebook where one `MODEL` constant should be used, installs split over multiple separate pip install commands, and noisy pip install output left unsuppressed because `%%capture` is missing. These are the four setup anti-patterns of the cookbook-audit skill in the anthropics/claude-cookbooks GitHub repository.